**Worked example: one settings object for four Zoom Cobrowse SDK features**

In the Zoom Cobrowse SDK, the customer page passes a settings object to `ZoomCobrowseSDK.init(settings, callback)`. The zoom-cobrowse-sdk skill in the partner-built Zoom plugin (GitHub repository anthropics/knowledge-work-plugins) shows four features in separate snippets, which are combined here.

```javascript
const settings = {
  allowAgentAnnotation: true,
  allowCustomerAnnotation: true,
  piiMask: {
    maskType: "custom_input",
    maskCssSelectors: ".pii-mask, #ssn",
    maskHTMLAttributes: "data-sensitive=true"
  },
  remoteAssist: {
    enable: true,
    enableCustomerConsent: true,
    remoteAssistTypes: ['scroll_page'],
    requireStopConfirmation: false
  },
  multiTabSessionPersistence: {
    enable: true,
    stateCookieKey: '$$ZCB_SESSION$$'
  }
};
```

**Drawing.** The first two lines give each role its own switch for drawing on the shared screen. `allowAgentAnnotation: true` lets the agent draw, and `allowCustomerAnnotation: true` does the same for the customer.

**Masking.** `piiMask` hides sensitive fields from agents. Setting `maskType` to `"custom_input"` masks specific fields. Those fields are picked out by CSS selector in `maskCssSelectors`, here `".pii-mask, #ssn"`, and by HTML attribute in `maskHTMLAttributes`, here `"data-sensitive=true"`.

**Scrolling.** Remote assist allows the agent to scroll the customer's page, and scrolling is the only type supported, which is why `remoteAssistTypes` holds just `'scroll_page'`. Because `enableCustomerConsent` is `true`, the customer has to approve. `requireStopConfirmation` governs confirmation when stopping, and the skill's example sets it to `false`.

**New tabs.** With `multiTabSessionPersistence` enabled, the session continues when the customer opens new tabs. `stateCookieKey` is the cookie key (base64 encoded).